Plugins API endpoints number 18 in total, spread over five resources for Claude Enterprise organizations. Plugins has five endpoints and plugin marketplaces has five. Plugin versions has four, installation settings has three, and shares has one. Plugin marketplaces sits under `/v1/organizations/plugin_marketplaces`, and the other four resources sit under `/v1/organizations/plugins`.